ID prefixes tell the three resources of Workload Identity Federation for the Claude API apart:

- `svac_...` marks a service account, the named non-human identity that a federated token acts as.
- `fdis_...` marks a federation issuer, the registration of an OIDC identity provider with the organization.
- `fdrl_...` marks a federation rule, which binds an issuer to a service account.

Each of these resources is configured in the Claude Console before a workload can exchange its JWT for an Anthropic access token.